**Comparison: CodePush deployment tools and CodePush update tools in Bitrise MCP**

Fourteen of the tools listed for Bitrise MCP share the prefix `codepush_`. Bitrise MCP is the Claude marketplace plugin for setting up and managing mobile CI/CD (continuous integration and continuous delivery) on Bitrise, and it lets users build, test and distribute iOS, Android, Flutter and React Native apps from their AI assistant. Its CodePush tools fall into two sets of seven: one set names deployments, and the other covers updates and metrics.

| Verb in the name | Deployment tool | Update or metrics tool |
|---|---|---|
| create | `codepush_create_deployment` | none listed |
| generate | none listed | `codepush_generate_update_upload_url` |
| get | `codepush_get_deployment` | `codepush_get_update`, `codepush_get_update_status`, `codepush_get_metrics` |
| list | `codepush_list_deployments` | `codepush_list_updates` |
| update or patch | `codepush_update_deployment` | `codepush_patch_update` |
| promote | `codepush_promote_deployment` | none listed |
| rollback | `codepush_rollback_deployment` | none listed |
| delete | `codepush_delete_deployment` | `codepush_delete_update` |

Both sets have get, list and delete tools. They use different verbs for modification: the deployment tool is named with "update", as in `codepush_update_deployment`, while the tool for an update is named with "patch", as in `codepush_patch_update`.

Promotion and rollback appear only on the deployment side, through `codepush_promote_deployment` and `codepush_rollback_deployment`. The update side has two names with no deployment equivalent, `codepush_generate_update_upload_url` for an upload URL and `codepush_get_update_status` for status. The metrics tool, `codepush_get_metrics`, is the one CodePush name that mentions neither a deployment nor an update.